# Questions and answers: serving a Claude Code plugin from a private registry

**Can Claude Code download a plugin archive that requires authentication?**
Yes. For a plugin with an `archive` source, you set `headers`, the HTTP headers that Claude Code sends with the download. They belong either on the marketplace's `url` source, for example an `extraKnownMarketplaces` entry, or beside `source` on the plugin's `marketplace.json` entry. The second option needs Claude Code v2.1.238 or later.

**Our registry issues a fresh token on request. What replaces a fixed header?**
A `headersHelper` command does, in either place, on v2.1.238 or later. Claude Code executes it and sends the printed JSON object as that place's headers.

**What must that command look like?**
Its text is limited to 500 characters of printable ASCII, and a run of four or more spaces isn't allowed. It prints a single JSON object on stdout, with header names as keys and strings as values, and it exits 0 inside 10 seconds. A command that mints a bearer token prints something like this:

```json
{"Authorization": "Bearer eyJhbGciOiJSUzI1NiJ9"}
```

**What if the same header is defined twice?**
Claude Code sends just one value. Between the two places, the plugin entry overrides the marketplace `url` source. Within one place, the command's output overrides `headers`.

**How do we test an entry before announcing it?**
Confirm that an entry with `headersHelper` also sets `"strict": false`, then install it from your shell:

```bash
claude plugin install my-plugin@your-marketplace
```

You are shown the helper command and the archive URL first. Claude Code downloads the zip once you accept, and not before.